**Our client can't keep a connection open to a remote MCP server, but it does expose an HTTP endpoint. Can the server just call us when something happens?**

Yes, through the webhook delivery mode of MCP Events, a Beta extension to the Model Context Protocol, provided the event type lists webhook as a supported mode. Your client calls `events/subscribe` to register a callback URL, and the server then POSTs signed events to it. The URL must be `https`, so a plain HTTP endpoint won't do. The subscription runs under a renewable TTL (time to live), meaning it has a limited lifetime that can be renewed.

Webhook is a good match for remote servers and for clients that can't hold a connection. Be aware that its ordering is best-effort; the `timestamp` field orders events.